**An optional header when creating an RBAC Group**

A request that creates an RBAC Group in a Claude Enterprise tenant may carry a string value such as `2026-10-21` in a header, and the header is not mandatory. That optional string header is `anthropic-version`, accepted by `POST /v1/organizations/rbac_groups` (Create RBAC Group) on the Claude API. The RBAC Groups API that includes this call serves only Claude Enterprise organizations.

```
anthropic-version: 2026-10-21
```